# Code review: an MCP server's `tools/list` result is missing required fields

**Submitted result**, from a server that implements Model Context Protocol (MCP) version 2026-07-28:

```json
{ "tools": [] }
```

**Comment 1: the shape is incomplete.** A `ListToolsResult` requires `resultType`, `ttlMs`, `cacheScope` and `tools`. Only `_meta` and `nextCursor` are optional among the named fields, and extra keys are allowed.

**Comment 2: add `resultType`.** Clients rely on it to determine how to parse the result, and a 2026-07-28 server MUST include it. The rule that a client MUST read an absent `resultType` as `"complete"` exists for servers on earlier protocol versions, so it does not excuse this one.

**Comment 3: add `ttlMs`.** The number hints at how long, in milliseconds, a client MAY cache the response before re-fetching. Its semantics are analogous to HTTP `Cache-Control` max-age.

**Comment 4: add `cacheScope`.** It states the intended scope of the cached response as `"public"` or `"private"`, in the manner of HTTP `Cache-Control: public` versus `Cache-Control: private`.

**Reference shape**, as given by the schema's own example:

```json
{
  "resultType": "complete",
  "tools": [{
    "name": "get_weather",
    "title": "Weather Information Provider",
    "description": "Get current weather information for a location",
    "inputSchema": {
      "type": "object",
      "properties": {
        "location": { "type": "string", "description": "City name or zip code" }
      },
      "required": ["location"]
    },
    "icons": [{
      "src": "https://example.com/weather-icon.png",
      "mimeType": "image/png",
      "sizes": ["48x48"]
    }]
  }],
  "nextCursor": "next-page-cursor",
  "ttlMs": 300000,
  "cacheScope": "public"
}
```